**A correctly built plugin still gets rejected**

Omar, a developer supporting a licensing board, followed the general plugins reference closely. His package includes a PDF template and two screenshots, and the administrator reports that the upload was refused.

Claude for Government accepts a narrower plugin format than the general plugins reference describes, so a package that follows only the general reference can be rejected. Apart from an optional `icon.png`, everything in the package must be text in UTF-8. The accepted text formats are `.md`, `.txt`, `.json`, `.yaml`, `.yml` and `.csv`, with some folders narrower still, and any other file type, anywhere in the package, is rejected. Moving the PDF or screenshots to another folder therefore doesn't help. Omar removes them, rewrites the template as a `.md` file, and the administrator uploads the zip again on the **Plugins** card under **Settings > Config**.